Cleaning up after a colleague's trial runs, an infrastructure engineer at a concert ticketing startup takes stock of the link between Claude Enterprise and the seating-map MCP server. One certificate authority (CA) from those trials is not used by anything. Her workaround so far is a wiki note saying "ignore this one."

The link is an MCP tunnel in Claude Enterprise, and a note is not her only option: a CA from a tunnel setup that is not in use can be revoked. Revocation belongs to the setup repairs, alongside running setup again. The repair is for a CA that is unused, so she should confirm that this one qualifies and then follow Anthropic's repair steps to revoke it.

Replacing a CA is described differently: it is a later run of the `setup` component with a setup token, which connects to `api.anthropic.com` on TCP port 443.